**Q: My logs show two different file IDs for one spreadsheet in a Claude Managed Agents run. I only uploaded it once. Did the TypeScript SDK upload it twice?**

One upload is all that happened. The second ID appears because creating a session with a mounted file makes a session-scoped copy, and that copy has its own ID.

```ts
const uploaded = await client.beta.files.upload({ file })
const session = await client.beta.sessions.create({
  /* ... */
  resources: [{ type: 'file', file_id: uploaded.id, mount_path: '/data.csv' }],
})
// session.resources[0].file_id !== uploaded.id
```

Here `uploaded.id` identifies the original file, and `session.resources[0].file_id` identifies the copy made for the session. Label them separately in your logs, and don't write code that expects them to match.